**`Kept N files created since then, because a restore failed`**

`Kept N files created since then, because a restore failed` is a Claude Code message about the files Claude created after the checkpoint, the earlier point you were restoring to. Because a restore failed, Claude Code left those `N` newer files in place. Nothing more is required if you want them. If you don't want them, delete them yourself.